**Messaging an agent whose session hit its budget**

To tell an agent to stop or continue its workflow runs once the session's budget is used up, first raise the budget or remove it. Until then, Claude Managed Agents (beta) answers a `user.message` with 400. Even if your plan is to stop the runs, expect those paused by the budget to resume when it's raised or removed, unless an interrupt paused them too. A workflow run here means one execution of the agent's multi-agent program. The session state that imposes this order is `idle` with the stop reason `budget_reached`.